Claude Sonnet 5.6 is an Anthropic model on Claude Platform, called with the model ID `claude-sonnet-5-6` on the Claude API. Anthropic positions it as the best combination of speed and intelligence. Its release date is December 21, 2026, and its status is Active (latest). The retirement commitment runs one year from launch: Claude Sonnet 5.6 will not be retired before December 21, 2027.